The closing summary of the cold-start-interview skill in Anthropic's corporate-legal plugin lists the active modules and flags thin or ambiguous answers worth revisiting. If M&A is active but no seed documents were provided, Claude asks for the diligence request list and a prior issues memo. For M&A users it also points to `/corporate-legal:cold-start-interview --new-deal`, which sets up deal-specific context on top of the house approach, and it names the M&A skills available: diligence extraction, deal team summaries, material contracts schedule, closing checklist and post-closing integration.